Verifying the signature on a token from an external OIDC identity provider requires that provider's signing keys. An Anthropic federation issuer gets them in one of three ways, which the Anthropic Terraform provider models as the nested blocks `discovery`, `explicit_url` and `inline`. All three sit under the `jwks` attribute of the `anthropic_federation_issuer` data source.

```hcl
output "jwks_discovery" {
  value = data.anthropic_federation_issuer.idp.jwks.discovery
}
```